Sometimes part of a Claude Team plan invoice is refunded after Anthropic has already sent it. Suppose an organization was charged tax, is later marked tax-exempt, and has that tax refunded. The refund is recorded in a separate document that points back to the invoice it relates to. For a Team plan bought directly on the web, that document is called a credit note.